Letting Claude fetch the current date and time in a chosen format takes a Python function, here `get_current_datetime(date_format="%Y-%m-%d %H:%M:%S")`, plus a tool specification for the Claude API. The specification mirrors the signature: the function name becomes `name`, and the parameter and its default appear under `input_schema`. Stored as `get_current_datetime_schema`, the dictionary contains:

```python
{
    "name": "get_current_datetime",
    "description": "Returns the current date and time formatted according to the specified format",
    "input_schema": {
        "type": "object",
        "properties": {
            "date_format": {
                "type": "string",
                "description": "A string specifying the format of the returned datetime. Uses Python's strftime format codes.",
                "default": "%Y-%m-%d %H:%M:%S"
            }
        },
        "required": []
    }
}
```